**Spotting the generated invoice among the content blocks**

A response to a Claude Messages API request that used the PDF Agent Skill is a list of content blocks, and a developer hunting for the finished invoice needs to know which type to open. The clue is how the file was made: the code execution tool ran the Skill's code with its Bash sub-tool. The block to inspect is therefore the one typed `bash_code_execution_tool_result`. Within it, files that were generated are listed as items of type `bash_code_execution_output`.